In the autumn of 2023, a backend developer at a logistics company had a collection of cloud functions on Amazon's platform. She wanted a language model to call them in the right order, and she wanted to know how mature the tooling for that was before proposing it.

Agents for Amazon Bedrock was the relevant feature. According to Anthropic's announcement of September 28, 2023, it could orchestrate and perform API calls using AWS Lambda functions, which matched what she already had on Amazon Web Services (AWS). On maturity, the announcement drew a distinction: Claude itself had become generally available on Amazon Bedrock, while Agents for Amazon Bedrock was then available in preview and listed on the roadmap of experiences that customers would soon gain. Anthropic also said that its own team had been instrumental in developing Agents for Amazon Bedrock.